`/commercial-legal:review`, in Anthropic's Commercial Counsel plugin, accepts that more than one review skill may apply to an agreement, and it lists three common combinations. A master services agreement (MSA) with a data processing addendum (DPA) exhibit goes to vendor-agreement-review, with the DPA noted. A SaaS subscription with an Order Form and a service level agreement (SLA) exhibit goes to saas-msa-review, which covers all three. An MSA with an auto-renewing Order Form gets vendor-agreement-review plus the saas-msa-review overlay.